Anthropic's guide "Building effective AI agents" ends with next steps for builders. It directs them to the Claude Developer Platform for the models, tools and technical documentation needed to implement AI agents, which includes API documentation, implementation guides and prompt engineering techniques. It also points to Agent Skills as the way to learn how to equip agents with specialized knowledge, workflows and tool integrations.